A puzzle-hunt site uploads each round's clue sheets so that Claude can give hints. The developer gives every upload a one-week lifetime and drafts a line for the project notes: "Clue sheets are guaranteed to be erased after seven days."

That line claims more than the setting provides. In Claude Platform's Files API, the upload parameter `expires_in_seconds` sets when a file expires, and a Messages API request that references an expired file fails. Expiry is not a guaranteed-deletion control, however, and it shouldn't be described as one.

Before relying on expiry for data handling, the developer should read up on how file expiration works in the Files API. An accurate note would say that hint requests referencing a clue sheet fail once it has expired. Deleting a file is a separate operation, which in the TypeScript SDK is `client.files.delete` called with the file's ID.